**Q: Under the cim-builder skill, what belongs in the company section of a CIM versus the industry section?**

The cim-builder skill in Anthropic's Investment Banking plugin gives each of these sections of a Confidential Information Memorandum (CIM) five topics.

Company Overview covers the business itself: history and founding story, mission and value proposition, a description of products and services, business model and revenue streams, and key differentiators and competitive advantages.

Industry Overview covers the setting: market size and growth dynamics expressed as TAM/SAM/SOM (total addressable, serviceable addressable and serviceable obtainable market), key industry trends and tailwinds, the competitive landscape, the regulatory environment, and barriers to entry.